**Supplying cloud credentials to Claude Code without mounting host files**

When Claude Code runs in a development container (dev container) against Microsoft Foundry, Amazon Bedrock or Google Cloud's Agent Platform, it authenticates with your cloud provider credentials, so those have to reach the container. Mounting the credential files from your host machine is the approach to avoid. Deliver the credentials as environment variables instead. Three routes are available for that: the workload identity of your cloud, a secret in GitHub Codespaces, or the `containerEnv` setting in `devcontainer.json`.